Organization model restrictions, which Claude Enterprise admins set by disabling models in the claude.ai admin console, reach Claude Code (v2.1.187 or later) as part of the account's entitlements. Claude Code receives them when it authenticates. They are delivered apart from any `availableModels` allowlist in settings. The server also applies the same restriction on its own whenever a session is created, so the client is not the only place where it is checked.